`zoom_rooms:write:location` is the granular OAuth scope behind two opposite Zoom Rooms operations. The Zoom plugin's scopes reference lists it, with an `:admin` or `:master` suffix, for "Add a location" and also for "Delete a location". The deletion endpoint is not listed with any delete scope.

```
Add a location / Delete a location
  zoom_rooms:write:location:admin
  zoom_rooms:write:location:master
```